Among the "Important" findings in REVIEW.md, the code-review instructions of Anthropic's anthropic-sdk-rust repository, three concern how SDK code treats requests and API data. One is a client-side copy of validation that the API does. Another is code that validates, reorders, defaults or drops part of a request the caller built. The third is code that fails on an enum member, union variant or field that this version of the SDK does not know.